**Letting a Slack channel work with Claude together**

A marketing team plans its launches in a Slack channel. Whenever someone wants Claude's help, Devon opens a private chat, relays the request, and pastes the answer back. His colleagues cannot see what he asked, and every correction has to pass through him.

Claude Tag removes the go-between. It adds Claude to Slack channels as a teammate that the whole team can see, steer, and hand work to. Once Claude Tag is set up for the launch channel, Devon's colleagues can give Claude tasks and redirect its work themselves. It differs from a connector for Slack, which gives Claude access to a person's Slack messages as data. When the goal is for an entire channel to see and steer Claude's work, Claude Tag is the product to set up.